**If I use the thread helper in the Anthropic Python SDK, do I still have to track which fields to repeat and which to strip each turn?**

No, the helper handles both rules of Claude message threads (beta). It omits the create-only fields, `system` and `tools`, from continue requests, and it sends the fixed fields, such as `model`, again on each turn. You supply them once when building the helper:

```python
client = anthropic.Anthropic()

thread = client.beta.messages.thread(
    model="claude-opus-5-6",
    max_tokens=1024,
    system="You help customers plan garden layouts.",
)
thread.send({"role": "user", "content": "I have a small shaded yard."})
reply = thread.send({"role": "user", "content": "What grows well there?"})
```

The first `send` creates the thread with `system` included. The second continues it without `system`, while repeating `model`. The helper also adds the beta header.